Running both a promptable and a non-promptable offering doesn't require a different organization for each. The dividing line under Enterprise Frontier Safeguards (EFS) falls elsewhere, between the organization your business uses internally and the one that serves your end customers. All end customers go through the second, the external organization, which the two offering types may share. Amazon Bedrock and Claude Models on Google Cloud (Google managed) are exceptions that use a separate account and a separate project, respectively.